**We're split between the two Bedrock offerings and the two Google Cloud ones. Where can custom tools be used with Claude Managed Agents?**

On Amazon Bedrock and on Claude Models on Google Cloud (Anthropic managed). Those two, along with the Claude API and Claude Platform on AWS, support custom (user-defined) tools on all models through the Messages API and through Managed Agents.

The other variants, Amazon Bedrock (bedrock-runtime) and Claude Models on Google Cloud (Google managed), list custom tools for the Messages API only, and Microsoft Foundry does the same. Model coverage there is still all models. The Messages API route is therefore the one that all seven platforms share: definitions go in the request's `tools`, and results go back as `tool_result` blocks.